A request from an unrelated account isn't failed just because its history contains account-bound reasoning. The Claude API drops those thinking blocks unbilled, since only the producing account or a linked account can use them. The definition of an account varies by platform. Blocks are restricted this way when they come from Claude Haiku 5.5, Claude Sonnet 5.5, Claude Sonnet 5.6, Claude Opus 5.6, Claude Mythos 5.2 or Claude Fable 5.2, as part of preserved thinking.